**Complete list, please: every Claude model in the progress updates beta, and where I get all of them.**

Nine models are in the beta for progress updates, the notes that Claude writes between tool calls:

- Claude Fable 5.2, Claude Fable 5.1 and Claude Fable 5
- Claude Mythos 5.2 and Claude Mythos 5.1
- Claude Opus 5.6 and Claude Opus 5.5
- Claude Sonnet 5.6 and Claude Sonnet 5.5

The whole set is available through the Messages API on the Claude API, Amazon Bedrock (bedrock-runtime), Microsoft Foundry (hosted on Anthropic), and Claude Models on Google Cloud in both the Anthropic managed and Google managed forms. Amazon Bedrock, Claude Platform on AWS and Microsoft Foundry (hosted on Azure) each cover only some of the nine.